**Resource checks in `build-env.md`**

`build-env.md`, an example Claude Code plugin command in the plugin-dev plugin's command-development skill (anthropics/claude-plugins-official), checks for two plugin resources with inline bash `test` commands. The first uses `test -x` on the build script and prints `EXISTS` or `MISSING`. The second uses `test -f` on the configuration file named after the first argument, `$1`, and prints `FOUND` or `NOT_FOUND`. Both paths start from `${CLAUDE_PLUGIN_ROOT}`, the variable that gives a portable path to the plugin.

```markdown
Check build script exists: !`test -x ${CLAUDE_PLUGIN_ROOT}/scripts/build.sh && echo "EXISTS" || echo "MISSING"`

Verify configuration available: !`test -f ${CLAUDE_PLUGIN_ROOT}/config/$1.json && echo "FOUND" || echo "NOT_FOUND"`
```